**Worked example: five messages on a first day with a repository**

Priya starts using the Claude Code CLI on a project that is new to her and meets five messages in turn.

1. Her login is old, and Claude Code shows `Your Claude session has expired. Sign in again to continue (claude auth login).` She runs `claude auth login` and carries on.

2. Next comes `Ignoring N permissions.allow entries from ... this workspace has not been trusted`, with a number in place of N. The project's allow entries exist, but Claude Code won't honor them until the workspace is trusted.

3. She tries to add a folder on a network share as a working directory. Claude Code refuses and says that it `is a network path, which cannot be added as a working directory`.

4. Enabling a plugin fails with `couldn't turn on <plugin>`. This message has the same fix as `a settings change wasn't saved`, so she makes `~/.claude/settings.json` and the project's `.claude/settings.local.json` writable and turns the plugin on a second time. Had another tool been generating one of the files, or had one been invalid, she would have needed a different fix.

5. Later, a stdio MCP server exits unexpectedly and is reported as `blocked by an unexpected stop earlier in this session (reconnect via /mcp)`. She enters `/mcp` and reconnects it.

The same messages and recovery commands apply in the Desktop app and in cloud sessions, which wrap the same CLI.